Driver vehicle inspection reports (DVIRs) can be reviewed in a conversation with Claude, and so can hours of service status and logs. The same goes for a fleet's safety events, safety scores and safety trends. To do this, a user connects Claude to their Samsara account, and the plugin in the Claude marketplace that makes the connection is Samsara MCP.